**Q: I'm a new grad student about to try the full scientific-problem-selection workflow from the Bio-Research plugin. Is there anything I should pull together first?**

There is. In Anthropic's Skill 9 meta-framework, Phase 1 (Preparation) takes place before you start and asks for three kinds of context.

The first is your background: research field, current position (grad student, postdoc, PI and so on), lab expertise and resources, and timeline constraints. The second is your starting point: a vague area of interest, a specific problem, existing work you must build on, or a completely fresh start. The third is your goals, which might be a publication target (journal tier and timeline), a degree requirement such as a thesis chapter, a funding application, a startup foundation or career development.